**Our analysts all know what our internal terms mean, but an AI agent wouldn't. Can the DataHub plugin for Claude help close that gap?**

That is one of the things it is meant to do. DataHub's MCP server, offered as a plugin in the Claude marketplace, surfaces curated knowledge: runbooks, FAQs, business definitions and vocabularies. DataHub's stated aim is that AI agents, given this material, operate with the same shared understanding as the organization's teams. So if your company has written down a business definition for a metric, the MCP server can surface it to the agent.